While testing a patch to a sales-email assistant built on Claude Haiku 5.5, a developer noticed one saved conversation scoring worse than before and wanted to roll back immediately. The patch had stopped the app from rewriting earlier turns in its Claude API requests.

One conversation is not enough to decide on. The patch is a preserved-thinking fix: it keeps the history before each `thinking` block unchanged so the block stays valid. Such fixes are kept or reverted on the whole slice, the set of test conversations replayed before and after the change. Compare the slice's share of conversations with a break and its first-break turns against the previous kept state, plus the quality eval where one applies. The rule works both ways, so a single conversation that improves sharply does not justify keeping a diff either.